A reader curious about how Anthropic's own DevRel staff configure Claude Code can study their real hooks, `CLAUDE.md` files, `settings.json` examples and complete personal workflows, along with commentary explaining the reasons. Three more categories sit beside those setups: demos of what is possible, launch demos, and reusable skills that the team uses but that are outside the official plugin marketplace. All four are gathered in the GitHub repository anthropics/claude-code-playground.